`api_actor` marks Claude Code usage that was authenticated with an API key. In Claude Code Analytics API records, this type shows up in the `actor` field and is identified by `api_key_name`, in place of the `email_address` that OAuth users have:

```json
"actor": {
  "type": "api_actor",
  "api_key_name": "platform-team-key"
}
```

The key name above is only an illustration. Reports built on these records attribute the activity to the named key.